An independent developer is sketching a live talk app where people drop into voice rooms, and he describes it as a "clubhouse alternative" with an "audio-only room." He wonders whether Claude's Zoom plugin has anything for an idea that never mentions meetings.

It does. The `build-zoom-video-sdk-app` skill, part of the partner-built Zoom plugin in Anthropic's knowledge-work-plugins repository, declares trigger phrases that mark requests it covers, and both of his phrases are among them. The full list is "custom video", "video sdk", "build video app", "video session", "video chat", "video call", "video conferencing", "custom video ui", "twitter spaces", "clubhouse alternative", "audio-only room", "screen sharing", "virtual background" and "native video sdk". The skill is a reference for the Zoom Video SDK, so its triggers reach beyond camera products to audio rooms and features such as screen sharing.